**Q: Empty virtualenv to first Claude Opus 5.6 reply through Google Cloud. Steps in Python?**

For Claude Models on Google Cloud (Google managed), install the Anthropic Python SDK with its `vertex` extra:

```bash
pip install -U "anthropic[vertex]"
```

Next, build an `AnthropicVertex` client from your project ID and a region. The value `"global"` selects the global endpoint.

```python
from anthropic import AnthropicVertex

project_id = "MY_PROJECT_ID"
region = "global"

client = AnthropicVertex(project_id=project_id, region=region)

message = client.messages.create(
    model="claude-opus-5-6",
    max_tokens=1024,
    messages=[{"role": "user", "content": "Hey Claude!"}],
)
print(message)
```

The client authenticates with Application Default Credentials. Before running it, confirm one project-level condition: Claude Opus 5.6 requires data sharing turned on or zero data retention approved for that model, and without either the request returns a 403 error.